**How do I work out how much of my budget a Claude eval hill-climb has used so far? I was going to keep a `total_spent` variable.**

Drop the variable. In the `/claude-api hillclimb` loop, cumulative spend is never a maintained counter, and it is computed from the recorded files. It has two parts:

1. `sum(cost_usd)` over every `vN/results.jsonl`, the per-case results file in each round's directory.
2. The billed `usage` recorded on failed attempts in each variant's `errors.jsonl` sidecar.

The second part is easy to forget. An attempt that failed but was billed has still cost money, so a total built only from `results.jsonl` comes out too low whenever such failures occurred. Add both parts and compare that figure with your budget.